To keep a Claude Managed Agents session within a spending limit, avoid building a loop that polls usage figures and interrupts the session once a threshold is passed. The platform already has a check that runs ahead of each model request and pauses work when consumed list cost has reached the cap. That check is put in place by creating the session with a `budget`.